A cautious researcher wants her own plugin to add a confirmation before some tool calls on a managed machine. Claude Code's sec-default mod permits this on `tool.check` over an allow, or over an ask that names nothing (the mode's own, or an engine check that no setting turns on). There her ask stands, because it is stricter.

Her ask is held, with the notice, over an ask that names a settings rule (`rule`), a classic hook (`hook`), a setting whose own check asked (`setting`), an organization's ask cap on the tool (`ceiling`) or a plugin, whoever configured it. The same applies over an ask that a host answers, where `e.approver` is `host`.

As for any hook's ask, a rule for the whole tool is not kept. A narrower rule that she saves is hers, but it settles nothing while the hook asks.